**What the setup component writes to `data/`, and where to run it**

The setup component of a Claude Enterprise MCP tunnel on Docker Compose writes two things to `data/`: its certificate authority (CA) and the proxy's server certificate. If a CA is already in that directory, setup keeps it. Run the component on the first host only. On an added host, it can put a second CA on the tunnel and replace the certificate that host had.